# The root span of a Claude for M365 turn

Claude for M365, the add-in family for Excel, PowerPoint, Word, and Outlook, can send its audit trail to an OpenTelemetry collector that you operate. The capability is open to Claude Enterprise organizations and to direct-provider deployments on Amazon Bedrock, Google Cloud Vertex AI, Microsoft Foundry, or an LLM gateway.

A span is a record of one operation, and each user turn produces a tree of them. The root is `agent.query`, with SpanKind `INTERNAL`. One exists per turn, and the add-in sends it when the turn ends, so a prompt arrives only once its turn is over.

Three resource attributes accompany this span and every other span and log record. `service.name` is always `office-agent`, and `service.version` is always `1.0.0`. Since the version never changes, the third attribute, `git.sha`, which holds the build commit, is how you tell builds apart.

Several attributes describe where the turn ran. `agent.surface` is `sheet`, `doc`, `slide`, or `mail`, and `agent.vendor` is `m` for Microsoft. `office.platform` takes `PC`, `Mac`, `OfficeOnline`, `iOS`, `Android`, or `Universal`, while `office.version` gives the Office build number. `agent.selected_model` names the model selected for the session.

Two attributes hold user-generated content. `user.message` is the prompt, cut to the attribute size cap (4,000 characters by default), and `document.url` points to the open Office document. The prompt's full length before truncation is in `user.message_chars`. A collector delivered by an administrator-managed settings document receives only the content categories the administrator selected.

On failure, the span gains `error.name`, the exception class name, and `agent.query_phase`, the phase the turn had reached.